**`allowManagedPermissionRulesOnly`: type, scope and default**

`allowManagedPermissionRulesOnly` is a Boolean Claude Code setting whose scope is Managed only, meaning it belongs in the settings an organization deploys. A value of `true` limits which permission rules from user, project, local and `--settings` files apply. The default is unset, which behaves like `false`: rules from those files apply in addition to the managed ones. This `managed-settings.json` turns it on:

```json
{
  "allowManagedPermissionRulesOnly": true
}
```